The recording goes, the chat text stays

Once a user's speech has been turned into text, Anthropic deletes the audio recording of it. Deleting the audio does not remove the words themselves, because the text of the chat is kept for as long as Anthropic's retention periods provide. This handling applies to dictation, the spoken-prompt feature in the Claude mobile apps, for accounts on consumer products such as Claude Free, Pro and Max.